**Matching the deletion to the amount of data**

Clearing one scheduled task from Claude's Slack work takes only deleting that routine, and deleting memory files is the next step up. Inactive sessions can be removed by a retention policy, provided the organization has that setting. A channel's recorded data goes when its scope is removed. The broadest option is disconnecting the workspace or Enterprise Grid, or uninstalling the app, though uninstalling on Enterprise Grid may not delete the data. Together these five make up the deletion controls for Claude Tag.